**An assumption about who owns the shell**

A developer of an audiobook production service designed her agent around a simple picture: one tool call at a time, and one caller using the shell. While reviewing a session that normalizes chapter audio, she finds tool calls coming from scripts, with more than one of them running commands.

That matches how Claude Managed Agents (beta, header `managed-agents-2026-04-01`) works when a session uses async tools. In such a session the agent calls its tools from scripts, and several scripts can use the shell. The shell is the one behind the built-in `bash` tool, which runs bash commands in a shell session and is enabled by default with `agent_toolset_20260401`. Her picture of a single shell user needs updating for any session where async tools are in use.